Output that nearly matches your brand but misses calls for showing Claude more of the brand. Finished decks, product screenshots or a sync from your code supply it, and after adding them you state precisely what should change. To judge the result fairly, request a plain deck and leave the brand out of the prompt; if it comes back looking like your company, your Claude design system is doing its job. You can run this check once the design system has saved content, which is when it enters your + > Design system menu. The beta is open to Pro, Max, Ultra, Team and Enterprise.